**How to reconnect to a Managed Agents session in Java without processing events twice**

A Claude Managed Agents session emits events that a client can stream live or list as history. When a Java client reconnects in the middle of a session, an event may show up both in the history and on the new stream. The remedy is to gather the IDs of past events and then skip those IDs while tailing. The calls live under `client.beta()` in the Anthropic Java SDK.

1. Open the stream with `streamStreaming` inside try-with-resources. It buffers live events while you do the next step.
2. Page through the history with `list(...).autoPager()` and put every ID into a `HashSet<String>`.
3. Iterate the stream, and `continue` whenever adding an ID to the set returns false.

Events come in many variants, and the `id` that they share is read from the raw `_json()` value.

```java
import com.anthropic.core.JsonValue;
import java.util.HashSet;
import java.util.Map;
import java.util.Optional;

try (var stream = client.beta().sessions().events().streamStreaming(session.id())) {
    var seenEventIds = new HashSet<String>();
    for (var past : client.beta().sessions().events().list(session.id()).autoPager()) {
        Optional<Map<String, JsonValue>> obj = past._json().orElseThrow().asObject();
        seenEventIds.add(obj.orElseThrow().get("id").asStringOrThrow());
    }

    for (var event : stream) {
        Optional<Map<String, JsonValue>> obj = event._json().orElseThrow().asObject();
        if (!seenEventIds.add(obj.orElseThrow().get("id").asStringOrThrow())) continue;
        // handle the new event here
    }
}
```

The `for (var event : stream)` form requires Java SDK 3.3.0 or later. Because the same set keeps growing in the live loop, one `add` call both records a new event and detects a repeat.